**Q: If we negotiate over an incoming C&D and stamp "settlement communication" on our emails, FRE 408 protects them, correct?**

Not by the label alone, according to the cease-desist skill in the ip-legal plugin of Anthropic's claude-for-legal repository. It warns that protection under FRE 408 (Federal Rule of Evidence 408) or a state equivalent attaches from substance and context, not labeling alone, so negotiating requires care on settlement-communication posture.

The skill lists negotiation as option B in receive mode. It fits when a middle-ground business deal resolves the dispute, such as a license, coexistence or a rebranding timeline. Besides the posture issue, negotiating commits time. The next step is a holding letter together with an opening negotiation track.